**Red Team Access: Credential Management**

Red Team Access, an access level of Anthropic's Cyber Verification Program (CVP), requires all Approved Users (people approved for the access) and all workloads to authenticate with short-lived credentials. Those credentials must be issued and managed by the native identity service of each deployment platform through which the customer accesses the model. Unlike Defense Access, the Red Team requirements state no Cutoff Date and no interim allowance for API keys.